Simplifying a pet-grooming salon's booking agent, a developer deleted the `advisor` and `subagents` lines from its Terraform file and applied. A week later she noticed that the agent still had both abilities.

This is how the Anthropic Terraform provider handles an agent's `multiagent_20261001` object, which holds the settings for delegating to subagents, starting workflow runs and consulting an advisor model. When `subagents`, `workflows` or `advisor` disappears from the configuration, the agent keeps whatever value it already has. Switching one off takes an explicit `disabled = {}` inside the setting:

```hcl
multiagent = {
  multiagent_20261001 = {
    subagents = { disabled = {} }
    advisor   = { disabled = {} }
  }
}
```

She adds this to the `anthropic_beta_agent` resource (a beta type for Claude Managed Agents) and applies again. Because `workflows` is omitted here, it stays as it was.